# Worked example: from a cURL test to TypeScript on `bedrock-mantle`

A developer wants to confirm access to Claude in Amazon Bedrock from a shell and then move the call into TypeScript. The `ant` CLI is ruled out for the test: it can call the `bedrock-runtime` endpoint, but it does not sign requests for `bedrock-mantle`.

**Building the URL.** The pattern is `https://bedrock-mantle.{region}.api.aws/anthropic/v1/messages`. The developer substitutes `us-east-1`, which also appears in the signing option.

```bash
curl https://bedrock-mantle.us-east-1.api.aws/anthropic/v1/messages \
  --aws-sigv4 "aws:amz:us-east-1:bedrock-mantle" \
  -u "$AWS_ACCESS_KEY_ID:$AWS_SECRET_ACCESS_KEY" \
  -H "x-amz-security-token: $AWS_SESSION_TOKEN" \
  -H "content-type: application/json" \
  -H "anthropic-version: 2026-10-21" \
  -d '{
    "model": "anthropic.claude-opus-5-5",
    "max_tokens": 1024,
    "messages": [{"role": "user", "content": "Hello, Claude"}]
  }'
```

Three headers accompany the request: the session token, the content type, and `anthropic-version: 2026-10-21`. The body has the shape used with the Claude API, and the endpoint streams with standard SSE.

**Moving to TypeScript.** The region becomes the `awsRegion` option, and the JSON body becomes the argument to `client.messages.create`.

```typescript
import { AnthropicBedrockMantle } from "@anthropic-ai/bedrock-sdk";

const client = new AnthropicBedrockMantle({
  awsRegion: "us-east-1"
});

const message = await client.messages.create({
  model: "anthropic.claude-opus-5-5",
  max_tokens: 1024,
  messages: [{ role: "user", content: "Hello, Claude" }]
});

const textBlock = message.content.find((block) => block.type === "text");
if (textBlock) {
  console.log(textBlock.text);
}
```

The field names `model`, `max_tokens`, and `messages` carry over from the cURL body without change. `AnthropicBedrockMantle` is imported from `@anthropic-ai/bedrock-sdk`.